**Handling intake requests in Slack without re-prompting**

Writing out the same directions for every request in a marketing intake channel is repetitive. The directions can be saved once: when tagged on a request, Claude should answer from the brand guidelines and marketing process docs, say which doc it used, and send anything undocumented to the right owner with a one-line summary. Starting that message with `@Claude remember for this channel:` stores it in channel memory, which applies to all threads in the channel. Claude Tag refers to a saved instruction of this kind as a standing role.